**Q: I'm new to Claude for Teachers. If I ask for a science lesson plan, will it hit me with a pile of questions straight away?**

The instructions say otherwise. The science reference (`references/science.md`) of the `k12-lesson-plan-creation` skill, in Anthropic's anthropics/k12-teacher-skills repository, tells Claude to read all available signals in the conversation before asking anything. It assesses four things: which state you teach in, whether you use the OpenSciEd curriculum, which grade band applies (K–2, 3–5, 6–8 or 9–12), and the standard and phenomenon context, meaning whether you gave a standard code, a topic, an anchoring phenomenon or a unit. Questions follow that assessment and are meant for key information that is still missing.